A consultant named Rashid has written a click-by-click checklist for locking down one cloud platform that hosts Model Context Protocol (MCP) servers. He wants the MCP Security Interest Group to adopt it, and he plans to include a client's unreleased product plans as background.

Both parts fall outside the group's scope. Product-specific hardening guides, meaning step-by-step configuration for individual host applications or cloud platforms, are documentation for those products rather than protocol work, so the checklist belongs with that platform's documentation. Competitively sensitive or non-public business information is also out of scope, per the MCP Antitrust Policy, so the unreleased plans must stay out of the discussion. If the checklist points to a threat that is specific to MCP itself, Rashid can bring that threat to `#security-ig` on the MCP Contributors Discord for vetting.